**I'm new to reviewing this. Once Claude's commands are sandboxed in a Claude Desktop Code session on Claude for Government, does that mean they can only see the project folder?**

No, reading and writing have different limits in the macOS and Linux sandbox. A sandboxed command can create or change files in three places: the session's folder, any other folders that **Allowed workspace folders** permits, and temporary locations. Reading is much broader. The command can read any file on the device that the user's account can open, unless **Block reads outside workspace folders** is on; that setting needs Claude Desktop 1.46388.1 or later. Keep in mind too that a sandboxed command runs without asking the user first by default.